Chloe writes long, multi-paragraph prompts for Claude Code in her IDE's terminal. Lacking an easy way to start a new line there, she drafts them in a text editor and pastes them in.

The `/terminal-setup` command in Claude Code fixes this by enabling Shift+Enter for newlines. It works in IDE terminals, Warp, or Alacritty, so Chloe runs it from her IDE's terminal:

```
/terminal-setup
```

Her deskmate Ben uses Apple Terminal on his Mac and asks whether the same command will help him. It will not, because Apple Terminal is not supported by `/terminal-setup`. Ben is thinking about changing terminals anyway, and there is a suggestion for him: the Claude Code team recommends Ghostty for synchronized rendering and 24-bit color.